**Sponsorship deals due before the board meeting**

A regional football league has ninety sponsorship contracts to check, and the board meets this afternoon. The developer wants a deadline on the job and a second look at each result.

Claude Managed Agents (beta, header `managed-agents-2026-04-01`) offers dynamic workflows: the agent writes a program that runs many agents in the background as a workflow run. Duration and division of labor can both be guided in the agent's system prompt:

```text
Give the run a one-hour time limit.
In a run, use one agent per contract. Then have a second agent review every contract, not only the ones where the first agent found something, and look for what the first agent missed. Anything that fails the review gets redone and reviewed again.
```

The reviewer also covers contracts that came back with no findings. Workflows need the `multiagent_20261001` type, which Amazon Bedrock doesn't offer.